Priya runs IT for a forty-person architecture studio on a Claude Team plan. A partner has noticed that staff can give Claude's replies a thumbs up or thumbs down and asks who in the firm gets to decide whether they can do that at all.

On Claude Team and Enterprise plans, that decision sits with the organization's Primary Owner or an Owner. These two roles can manage the ability of the organization's members to submit feedback to Anthropic through thumbs up / thumbs down. If Priya holds either role, she can make the change herself by using the toggle for the Rate chats setting. If she holds neither role, she should take the partner's question to the studio's Primary Owner or one of its Owners, since they are the people who manage it.